Before approving any cleanup command, the maintainer of an open-source documentation site likes to take a few minutes. His review bot assumes that the shell will be exactly as it was when the agent asked, however long he deliberates.

That assumption fails once the bot's Claude Managed Agents sessions (beta, header `managed-agents-2026-04-01`) use async tools, which let the agent keep working while tool calls are open. A call that waits on the client doesn't stop the agent's other work, so a client that confirms `bash` calls should expect the shell's state to change while the call waits.

The mechanics stay simple. A call event whose `evaluated_permission` is `ask` needs review, and the bot keeps reading the stream and sends a `user.tool_confirmation` event with the decision. The approval holds that one call only, so the maintainer has to judge the command knowing that the shell may differ when it runs.